**`journaled(prompt, compute)`: how writes are protected**

`journaled(prompt, compute)` persists subagent results to a JSON journal in Anthropic's Python orchestration-mode example for the Claude API. Since the fan-out writes from many threads, the function holds a `threading.Lock` while saving. Inside the lock it reloads the journal, adds the result under the prompt's hash, writes a `.tmp` file, and swaps that file into place with `os.replace`, which is atomic on POSIX and Windows.

```python
_journal_lock = threading.Lock()

with _journal_lock:
    journal = _load_journal()
    journal[key] = result
    temp = f"{JOURNAL_PATH}.tmp"
    with open(temp, "w") as file:
        json.dump(journal, file)
    os.replace(temp, JOURNAL_PATH)
```